**Profilers Compared with Claude.ai and Claude Code**

A profiler is a tool that identifies where an application spends its time. Anthropic's article "Optimize code performance quickly," dated October 6, 2025, contrasts profilers with two of Anthropic's own products: Claude.ai, a web interface, and Claude Code, an agentic terminal coding tool. Every entry below is the article's characterization.

| | Profilers | Claude.ai | Claude Code |
|---|---|---|---|
| When used | Typically after user complaints or monitoring alerts | Before profiling environments or benchmark suites are set up | When problems span multiple files or need architectural changes |
| What is examined | Flame graphs and CPU hotspots | Short pasted code snippets | The entire codebase, analyzed autonomously |
| What it reveals | Where time goes | Why code is slow and how to fix it | Links between recent changes and performance degradation |

The profilers named are Chrome DevTools, New Relic and Datadog. With them, developers do the work of correlating slow functions with business logic. The article identifies two limits. Profiling does not show why a specific code path is inefficient, and profiling in production needs careful sampling so that performance is not hurt further.

Claude.ai is positioned as an early check. Pasting a snippet is meant to establish whether an issue is algorithmic, structural or configuration-related, which helps a developer decide between a quick code change and a comprehensive architectural review.

For Claude Code, the article's claim is that its optimization recommendations are specific and target root causes instead of symptoms.